Picking the `auto` permission policy for a Claude Managed Agents agent in Go needs no field values; a pointer to an empty struct is enough. From Go SDK 1.72.0 on, that struct is `anthropic.BetaManagedAgentsAutoPolicyParam`, placed in the `OfAuto` slot of the policy union, which in turn fills the `PermissionPolicy` field of the toolset defaults. Under `auto`, a call may pause for approval, and an unwatched run should answer `deny`.

```go
defaults := anthropic.BetaManagedAgentsAgentToolsetDefaultConfigParams{
    PermissionPolicy: anthropic.BetaManagedAgentsAgentToolsetDefaultConfigParamsPermissionPolicyUnion{
        OfAuto: &anthropic.BetaManagedAgentsAutoPolicyParam{},
    },
}
```